`base_url` is an argument of the `Anthropic` client in the Anthropic Python SDK. It changes the API base URL, meaning the address to which the client sends its Claude API requests. The same setting has an environment-variable form, `ANTHROPIC_BASE_URL`, so the address can come either from code or from the environment.

```python
from anthropic import Anthropic

client = Anthropic(
    base_url="http://my.test.server.example.com:8083",  # or ANTHROPIC_BASE_URL env var
)
```